Async tools on the Claude Messages API are not HIPAA eligible. The status applies to `/v1/messages` requests that include the wait tool or tool results with `status: "running"`, which are the pieces that let an application answer a slow tool call early and send its outcome later. Zero data retention is a separate status: async tools are eligible for it, with restrictions that apply to Covered Models, and that eligibility doesn't extend to HIPAA.